**Would generating a fresh key on the Claude Console's Admin keys page let me pull chat messages from the Compliance API? I'd rather not manage a second key type.**

A new key from that page won't help. A Console Admin API key (`sk-ant-admin01-...`) created on the Admin keys page can't hold `read:compliance_user_data`, so calls to user data endpoints such as chats and messages return a 403 `permission_error`. For that data, use a Compliance Access Key (`sk-ant-api01-...`) created in claude.ai with `read:compliance_user_data` selected.

If the Activity Feed is all that you need, point the Admin API key at `GET /v1/compliance/activities` instead. That works when the key was created while the Compliance API was enabled. A standalone Console organization, meaning one with no parent organization, cannot create a Compliance Access Key.